**What to log when an async tool request fails**

Record the start of the error message, because in most cases it locates the offending block or field. A fault in the third message's first block, for instance, appears as `messages.2.content.0`. Record the status too. A 404 can occur when a result is sent on a message thread and is named `thread_not_found`. A 400 for a broken async tool rule, such as a missing wait tool, means the Claude Messages API stopped before calling Claude, and its type is `invalid_request_error`.